**Why a streaming client sees a null stop reason**

A developer who streams from the Claude Messages API and reads the stop reason from the first event gets `null`. That result is expected, because the initial event, `message_start`, always carries `stop_reason` as `null`. To learn why Claude stopped, for example whether the output hit the token limit or finished naturally, the client reads a different event. The one event type that supplies the value is `message_delta`, and the remaining event types leave `stop_reason` out entirely.